**Isn't a custom tool just a nicer name for a shell command? I don't see what my code gains in a Claude API agent.**

It gains a hook into one specific action. When Claude calls a dedicated tool, your harness (the code handling Claude's tool calls) knows which action is requested and receives typed arguments for it. That allows four things:

- **Intercept** the call as it arrives.
- **Gate** it, for instance behind user confirmation.
- **Render** it with custom UI.
- **Audit** the action.

Send the same action through bash and the harness sees only an opaque command string, shaped like every other bash call. A `send_email` tool, for example, is easy to hold for confirmation.